Claude Opus 5.5 works through more of an analysis before asking for direction, and it reads across documents in ways that catch what a surface read would miss. In due diligence, an open instruction takes advantage of this. Telling Opus 5.5 to "flag anything that changes the investment thesis" often surfaces findings that the user did not know to look for in the uploaded filings.